Writing a server for a farm equipment dealer, Ingrid sees that the standard's own failure numbers stop at -32022. She is tempted to claim -32023 for "part out of stock" because it looks free.

It is not available to her. In the Model Context Protocol (MCP), error codes `-32020` to `-32099` are defined exclusively by the MCP specification. Implementations MUST NOT emit any code from this sub-range that the specification does not define, and they MUST use the defined codes only with their specified meanings.

Specification version 2026-07-28 defines three:

| Code | Name |
| - | - |
| `-32020` | `HeaderMismatch` |
| `-32021` | `MissingRequiredClientCapability` |
| `-32022` | `UnsupportedProtocolVersion` |

Ingrid can neither emit `-32023` nor repurpose one of these three for stock problems. Her code SHOULD sit outside the JSON-RPC reserved range of `-32768` to `-32000`.